**New to pagination here. I listed my org's Claude API rate limits with `limit=2` and got a `next_page` string back. What do I do with it?**

That string is a cursor, and it means `limit` cut the result short. Send the beta `GET /v1/organizations/rate_limits` request again with the cursor in the `page` query parameter. Here the shell variable `NEXT_PAGE` holds the value you received:

```bash
curl -G https://api.anthropic.com/v1/organizations/rate_limits \
    --data-urlencode "limit=2" \
    --data-urlencode "page=$NEXT_PAGE" \
    -H 'anthropic-version: 2026-10-21' \
    -H "Authorization: Bearer $ANTHROPIC_API_KEY"
```

The cursor is opaque, so pass it back unchanged rather than parsing it. Repeat until `next_page` is `null`, which signals that no entries remain beyond that response.